# Decision guide: where should this work run in Claude Code?

Claude Code offers several places to do a task. A subagent is a worker with its own context window that returns a summary, but it is only one option among five.

| Your situation | Choose |
|---|---|
| You expect frequent back-and-forth or iterative refinement | Main conversation |
| Planning, implementation, and testing share a lot of context | Main conversation |
| The change is quick and targeted | Main conversation |
| Latency matters | Main conversation |
| The task generates verbose output your main context doesn't need | Subagent |
| You want to limit the tools available for the task | Subagent |
| The work is self-contained and a summary is enough | Subagent |
| You want a reusable prompt or workflow that runs in the main conversation's context | Skill |
| You have a question about something already in the conversation | `/btw` |
| The work must keep running in parallel, or is too large for one context window | Separate sessions |

**Why latency favors the main conversation.** Any subagent that isn't a fork of the conversation starts fresh, so it may spend time gathering context before it can begin.

**Skills versus subagents.** The dividing line is context. Skills suit reusable instructions that belong in the main conversation, whereas a subagent works in isolation from it.

**What `/btw` can't do.** The command has no tool access, so it suits questions about material already in the conversation. Its answer is not added to history.

**When subagents are too small.** Subagents work within a single session. For larger or continuing parallel work, start separate sessions and let Claude pass findings between them.